`CacheControlEphemeral::new()` starts a cache control value whose TTL (time to live, how long a prompt cache entry lasts) can be chosen. In the Claude API Rust SDK (the `anthropic` crate, in beta), chaining `.ttl(CacheControlEphemeralTtl::OneHour)` onto it requests a 1-hour TTL. The result is passed to `cache_control` where `CacheControl::ephemeral()` would otherwise go.

```rust
let params = params.cache_control(
    CacheControlEphemeral::new().ttl(CacheControlEphemeralTtl::OneHour),
);
```